The Claude Academy course "Introduction to Claude Tag" closes with a lesson on reviewing your team's habits. That lesson supplies a checklist, titled "Check one channel, habit by habit," which is meant for use once the course is finished. It walks through habits for working with Claude one row at a time, and you mark which ones you and your team already follow with Claude in a single channel.